Four replies out of 219 did not come from the model configured to give advice. In each of those cases a production safety filter stopped that model's answer, and Claude Opus 5 supplied the reply instead. This happened during two August 30, 2026 runs of Surge AI's Chartography chart-reading benchmark, where Claude Opus 5 at low effort did the tasks and asked for help on 88% of them in both runs. Scores came in at 63.0 and 67.0, and each chart cost $0.47 USD. The model giving advice was Claude Fable 5.1, attached through the Claude Managed Agents advisor.